Logs from a sailing trip planner on Claude Opus 5.6 look uneven. After the tide table lookup, Claude went straight to the marina tool. After the wind forecast, it reasoned for a while first. The developer suspects that a setting is flickering on and off.

Both traces fit interleaved thinking, which lets Claude think between tool calls. Because the feature belongs to adaptive thinking, Claude is the one that determines when a result needs more thought, and it often skips thinking when the next call is obvious. A tool result creates an opportunity to think, with no guarantee of a thinking block.

If Claude Opus 5.6 moves on too fast, the developer can raise effort or add a line to the system prompt:

```text
After each tool result, reflect on what it shows and plan your next step before you act.
```